**Code review: a shared Claude Code launch script**

The pull request adds this script and a note saying "works on 2.1.208 and later."

```bash
export CLAUDE_AX_SCREEN_READER=1
claude --ax-screen-reader --forward-subagent-text
```

**Comment 1, both lines.** Screen reader mode is switched on twice. Claude Code 2.1.208 (July 14, 2026) offered three alternatives for this opt-in plain-text rendering: the `--ax-screen-reader` flag, `CLAUDE_AX_SCREEN_READER=1`, or `"axScreenReader": true` in settings. Pick one. Spoken announcements of permission mode changes on Shift+Tab came later, in 2.1.210 (July 14, 2026).

**Comment 2, line 2.** The version note is wrong for `--forward-subagent-text`, which was added in 2.1.211 (July 15, 2026) together with `CLAUDE_CODE_FORWARD_SUBAGENT_TEXT`. Its job is to put subagent text and thinking into stream-json output. Keep it only for runs that produce stream-json, and raise the stated minimum to 2.1.211.

**Comment 3, follow-up work.** The description mentions adding timeout and token budget variables next. Once the minimum is 2.1.211, spellings like `64_000` and `1e6` are fine, because that release updated integer environment variables for timeouts, token budgets and retry counts to accept digit separators and scientific notation.

**Comment 4, vim users.** The description asks how to leave insert mode with `jj`. That belongs in settings, not in this script. The `vimInsertModeRemaps` setting from 2.1.208 maps two-key insert-mode sequences to Escape in vim mode. Anyone who also wants `s` and `S`, which substitute a character and a line, to work in NORMAL mode needs 2.1.211.

**Verdict:** changes requested.